Models that strip previous thinking blocks (Opus models before Claude Opus 4.5, Sonnet models before Claude Sonnet 4.6, and Haiku models through Claude Haiku 4.5) make an exception during tool use on the Claude API. The thinking block that accompanies a tool request remains in the input next to its tool result. It keeps counting toward the context window until the next user turn arrives.